After adding three columns to her inventory database, a backend developer reran the step that indexes her schema. The new columns never appear in the search results that feed Claude's prompt.

She is using the Python `VectorDB` class from the Claude Cookbook guide "Text to SQL with Claude" (published September 23, 2024), a store of VoyageAI embeddings (numeric vectors of text). Its `load_data` method runs only when no embeddings are loaded:

```python
def load_data(self, data):
    if not self.embeddings:
        texts = [item["text"] for item in data]
        self.embeddings = [
            emb
            for batch in range(0, len(texts), 128)
            for emb in self.client.embed(
                texts[batch : batch + 128], model="voyage-2"
            ).embeddings
        ]
        self.metadata = [item["metadata"] for item in data]
        self.save_db()
```

On an empty store, it takes items with `"text"` and `"metadata"` keys, embeds the texts with `voyage-2` in batches of 128, stores the metadata and saves. Her store was already populated, so the call did nothing.